`@beta_tool` and `client.beta.messages.tool_runner` work as a pair in the Anthropic Python SDK to call tools automatically. The decorator turns a function into a tool, the runner (in the `beta` namespace) receives it through `tools`, and a `for` loop over the runner prints each message.

```python
import json
from anthropic import Anthropic, beta_tool

client = Anthropic()


@beta_tool
def get_weather(location: str) -> str:
    """Get the weather for a given location.

    Args:
        location: The city and state, for example, San Francisco, CA
    """
    return json.dumps(
        {"location": location, "temperature": "68°F", "condition": "Sunny"}
    )


runner = client.beta.messages.tool_runner(
    max_tokens=1024,
    model="claude-opus-5-6",
    tools=[get_weather],
    messages=[{"role": "user", "content": "What is the weather in SF?"}],
)
for message in runner:
    print(message)
```